**An open app makes offline provisioning fail on Windows**

Provisioning the offline package of Claude Desktop on third-party (3P) fails if the app was left running, because removing the standard package does not shut it down. To rule this out, the administrator runs `Get-Process -Name claude -ErrorAction SilentlyContinue` twice, once after users quit and again immediately ahead of the removal, and an empty result is required both times. Each signed-in user closes the app through the menu path **☰ > File > Exit**.